Forty curators and registrars at a natural history museum are about to get a collections-search tool in Claude. The developer drafting the announcement email hopes to write, "Nothing to do, you're already connected."

The email needs a different line, since the tool's MCP server uses OAuth and sits behind a Claude Enterprise MCP tunnel. Auto-connect with Enterprise Managed Auth doesn't work through a tunnel. Each member has to sign in to the MCP server individually.

For the museum, all forty people complete the OAuth sign-in themselves, and the launch plan should include that step in the announcement and in onboarding for new hires. One related detail matters for capacity: any tunnel route for an OAuth authorization server counts toward the tunnel's maximum of 100 routes.